**Q: We're splitting our old idle handler in two for a new Claude Managed Agents client with async tools. It used to answer tool calls and also decide when to quit. Which half survives?**

The quitting half survives unchanged. In a session created with `async_tools={"type": "enabled"}`, an idle with `requires_action` still means keep reading, and any other idle still means stop. That rule is the idle-break gate, and it is the same with or without async tools.

Move the answering half out. The session can stay `running` while a call waits on you, so an idle might never come for that call. Answer each call when its own event arrives: start a custom tool marked `allow`, allow or deny a call marked `ask`, and don't run one marked `deny`.